**Q: I'm new to this. For Autodesk Fusion in the Claude for Manufacturing plugin, I assume I just flip a switch in Claude's connector settings, like with Microsoft 365?**

No, the documented step for Fusion happens inside Fusion itself. Open the Fusion **desktop** app, go to *Preferences → General → API*, and enable **Fusion MCP Server**.

That server runs locally on your own machine, and it needs Fusion to be open with a document. The plugin's `known-systems.md` reference lists Fusion as a first-party integration for the desktop app only. One extra step applies if you changed the server's port from 27182: set `FUSION_MCP_PORT`. Fusion is one of the four connectors that Claude for Manufacturing supports, along with Microsoft 365, Oracle NetSuite and Infor M3.